Before committing to a design, the developer of a sports-statistics site wonders whether switching models or clouds would get his overnight recap agent out of beta status. Perhaps an older model is fully released, he thinks, or a different platform is further along.

No combination changes the status. Claude Managed Agents, the pre-built agent harness for long-running and asynchronous work, is in beta on every model. The same beta status holds on all four platforms that offer it: the Claude API, Amazon Bedrock, Claude Platform on AWS, and Claude Models on Google Cloud (Anthropic managed). Choosing `claude-sonnet-4-6` over `claude-opus-5-6` leaves it unchanged, and the required beta header is `managed-agents-2026-04-01`. Platform choice matters in a different way: on the three cloud platforms, some features and session behavior differ from the Claude API.